A backend engineer at a logistics firm, Tomás, is writing a cleanup script for his team's Claude setup on Amazon Bedrock. His notes refer to memory stores by nicknames such as "old routing notes", and he wonders which value tells the API what to remove.

The beta Delete a Memory Store endpoint on Amazon Bedrock has a single path parameter, `memory_store_id`. It is a string holding the ID of the store to delete, and such IDs have the form `memstore_...`. The value goes at the end of the URL path:

```
/anthropic/v1/memory_stores/{memory_store_id}
```

Tomás therefore maps each nickname to its `memstore_...` ID and passes that ID in the path. He reviews the mapping first, since a deletion is permanent and the removed ID can't be taken by another store.